`text_editor_code_execution_view_result`, `text_editor_code_execution_create_result`, and `text_editor_code_execution_str_replace_result` are the three result types of the file sub-tool in the Claude API's code execution tool, one for each command. A view result has `file_type`, `content`, `num_lines`, `start_line`, and `total_lines`. A create result has only `is_file_update`, which says whether the file already existed. A replace result has `old_start`, `old_lines`, `new_start`, `new_lines`, and `lines`, a diff with `-` and `+` prefixes.

```json
{
  "type": "text_editor_code_execution_create_result",
  "is_file_update": false
}
```